**Onboarding memo: habits for scripts that touch our memory stores**

Welcome to the team. Our agents run on Claude Managed Agents and keep notes between sessions in memory stores, a public beta feature. We use the Python SDK, which sends the `agent-memory-2026-07-22` header on `client.beta.memory_stores.*` calls by itself. Leave `managed-agents-2026-04-01` off those calls, since sending both headers returns a 400.

**Look before changing anything.** This loop prints what a store holds:

```python
for m in client.beta.memory_stores.memories.list(store.id, path_prefix="/"):
    if m.type == "memory":
        print(f"{m.path}  ({m.content_size_bytes} bytes, sha={m.content_sha256[:8]})")
    else:
        print(f"{m.path}/")
```

The first branch prints a memory with its byte count and the start of its hash. The second handles `"memory_prefix"` entries, the directory-like nodes. Both the size and the hash come back without `view="full"`. Add that argument only when you need `content`, which the default `"basic"` view omits.

**Close the directory name with a slash.** Suppose a store has both a `/notes/` folder and a `/notes_backup/` folder. `path_prefix="/notes/"` matches `/notes/a.md` and excludes `/notes_backup/old.md`, which keeps a script away from similarly named paths. To bound how far the listing walks the tree, use `depth`, which is its own parameter.

**Treat a failed precondition as a request to look again.** Our edits go through `memories.update` with `precondition={"type": "content_sha256", "content_sha256": mem.content_sha256}`, where `mem` is the memory we read. If you get `409` `memory_precondition_failed_error`, the hash you sent differs from the memory's present state. Read the memory once more, redo your change on the fresh text, and retry with the new hash.